**Azure Key Vault key for an EFS customer**

Azure Key Vault is one place where a platform's customer can hold their key for Enterprise Frontier Safeguards (EFS) on Claude Platform. At the step in Anthropic's Azure guide that adds the organization tag, the customer adds a second tag, `anthropic-efs-user-profile`. Its value is the user profile ID with its capital letters intact, for example `uprof_011CZkZCu8hGbp5mYRQgUmz9`. Three values then go back to the platform company: the vault URI, the key name and the tenant ID.